Devon, an operations lead, has been asked to get several departments using Claude in Slack. So far people send it an occasional request, results vary, and nobody knows what a more mature way of working would look like.

Claude Tag, which brings Claude into a team's Slack workspace, involves three practices when it is used across an organization. One is setting up where Claude Tag has context. Another is writing a task that goes well. The third is moving from one-off requests to work that Claude Tag runs on its own. Devon can organize the rollout around these three areas. Claude Academy covers them in a 10-minute tutorial called "Best practices for using Claude Tag", which he can read himself and pass along to each department.